**My team wants to benchmark Claude against the model we ship today. Our eval harness only speaks the OpenAI SDK. Is a rewrite required first?**

No rewrite is needed for an evaluation. Anthropic offers an OpenAI SDK compatibility layer, which lets an official OpenAI SDK send its requests to the Claude API, so your harness can run against Claude models after a few code changes. Testing and comparing model capabilities is exactly what the layer is primarily meant for.

Keep the scope in mind if the benchmark goes well. For most use cases, the compatibility layer is not considered a production-ready or long-term solution, so plan the shipping integration around the native Claude API.